Cost-per-outcome, not the number of tokens consumed, is the primary metric that Anthropic recommends for judging the value of AI. That advice appears in a post written for IT admins who want visibility into their organization's Claude costs and ways to manage them. Anthropic released the post on August 4, 2026, under the title "A guide to cost visibility and control in Claude."